# Speed that is bought: money, capability and lost answers

Several latency levers on the Claude API shorten a wait by giving something up, and each has its own currency.

Fast mode is paid for in money. It produces output more quickly at a higher price, and it enters the picture for long visible output after that output has already been shortened. The alternative at that stage is a different model. Changing models is a migration, and the task as a whole may not finish sooner just because the new model is faster. Where the current model is bigger than the work requires, model and effort are swept together on the project's eval, the test set that shows whether quality held.

Effort is paid for in capability. It is the lever for a workload whose output is mostly thinking, and it can be lowered per message where turns differ from one another. Disabling thinking completely is the steepest version of the trade. After either change, two figures need checking: the typical wait and the slow tail, meaning the slowest share of tasks.

The slow tail has levers of its own, and choosing among them depends on first learning why a few tasks lag far behind the others.

| Cause | Lever |
|---|---|
| Long work | Limits and signals |
| Variance | Hedged requests |
| Stalls | Retry settings, rate-limit headroom, compaction kept off the user's path |

A limit is paid for in answers, since a stop that fires costs one. A hedged request, which is a second attempt sent when a task reaches its deadline, adds the cost of that attempt for every task that gets that far.